Losing Claude's earlier reasoning is the accepted price of deleting a secret, or personal data that has to go, from a conversation. Each message and summary carrying it is scrubbed, along with `system` and `tools`, and later thinking blocks are deleted. If it lives in a compaction block, that block is discarded in favor of a summary the developer writes. Routine masking is different: a harness that does it regularly should do it ahead of the first send. Safety and privacy thus outrank preserved thinking.